**`memory_store`: the only session resource for self-hosted sandboxes**

`memory_store` is the single resource type that sessions on a self-hosted environment accept in Claude Managed Agents (beta). A self-hosted environment runs the agent's tools on infrastructure you control. Including a `file` or `github_repository` resource in such a session makes the API reject it with a 400 error. Scheduled deployments aimed at a self-hosted environment are held to this restriction too.